**Search in the unified Claude experience**

Search in the unified Claude experience covers a person's chats and their new conversations. Older Claude Cowork tasks fall outside it and don't appear in the results. The unified experience, in which chat and Cowork share one conversation, is available on Pro, Max, and Ultra plans and on Team and Enterprise plans where **Chat and Cowork unified** is turned on. Older tasks remain findable by name in **Recents**.